**How did Canto's CEO personally push AI adoption among staff?**

Wain Kellum told Anthropic that he made it one of his key themes as Canto's CEO "that everyone's job description has changed, and that if we didn't each evolve, we wouldn't be competitive in the workforce of the future." He also worked with individuals. After Canto made Claude available company-wide, he scheduled time with employees who showed high usage so they could tell him what they were doing, and together they tried to articulate the specific benefit of what the employee had built. Wins with a great return on investment or a better outcome were showcased and celebrated company-wide.